**Isolating a federation failure, one layer at a time**

When Workload Identity Federation (WIF) does not yield a Claude API token, work through the layers in order. A success looks like this: a JWT from your identity provider is posted to `POST /v1/oauth/token` with the RFC 7523 `jwt-bearer` grant, and Anthropic returns a short-lived `sk-ant-oat01-...` token acting on behalf of the federation rule's target service account. Issuance depends on two checks, one against the issuer's JWKS (its public keys) and one against the rule's match conditions.

**Layer 1: the keys.** Can Anthropic fetch and parse the JWKS from the URLs you entered? In the Claude Console's **Connect workload** wizard, the optional **Verify issuer** dry run answers that before any resource is created, catching reachability and configuration mistakes.

**Layer 2: the claims.** Read the workload's JWT. Its `iss` claim identifies the provider, so compare it with the issuer you registered. Its `sub` and other claims identify the specific workload, so compare them with the rule's match conditions.

**Layer 3: the timing.** After creating the issuer, service account and rule, the wizard waits 15 minutes for a successful exchange triggered by your workload. An expired window deletes nothing, and the rule's detail page offers the test again.

**Layer 4: the exchange itself.** Application code normally never sees this request: the client is built without an API key, and the Anthropic SDK performs the exchange, sends the token on each call and renews it ahead of expiry. For debugging, or in a language with no SDK support, send the underlying HTTP request yourself. The response follows RFC 6749 §5.1.